A team that maintains organization tooling in several languages needs one thing everywhere: a way to visit all items of a Claude Admin API list without requesting pages by hand. Two SDKs do it with plain iteration: Python loops over the returned iterator, and TypeScript uses `for await`. Go has a separate method, `ListAutoPaging`, driven by `.Next()` and `.Current()`. The remaining five add a call on the list: `page.Paginate()` for C#, `.autoPager()` for Java, `.auto_paging_each` for Ruby, `.auto_pager()` for Rust, and `->pagingEachItem()` for PHP, which requires release 0.55.0 or newer.